`agent_loop(prompt, tools)` runs one agent in the Claude Cookbook "Tool evaluation" notebook (September 10, 2025), using the `anthropic` Python SDK with `model = "claude-sonnet-4-6"`. It starts `messages` with the user's prompt, calls the API with the evaluator system prompt `EVALUATION_PROMPT`, and stores the assistant's reply:

```python
response = client.messages.create(
    model=model,
    max_tokens=4096,
    system=EVALUATION_PROMPT,
    messages=messages,
    tools=tools,
)
messages.append({"role": "assistant", "content": response.content})
```

Then, under `while response.stop_reason == "tool_use":`, it runs the requested tool, appends the tool's result and makes the same API call again.